**How much checking does a Claude Code run need?**

When nobody observed a task while Claude Code carried it out, the only way to know what happened is to piece it together afterward. For that reason a continuous integration job with no human in the loop, or any other unattended run, deserves a serious review before the work ships. Sitting through a brief session and following its messages is a different case, because a fast look covers it. The principle that links the two cases is verifying in proportion to supervision: the less you watched, the more you verify.